**The `contact-center/android` skill**

`contact-center/android` is a skill in the partner-built Zoom plugin, a Claude plugin for planning, building and debugging Zoom integrations. It lives in Anthropic's GitHub repository anthropics/knowledge-work-plugins at `partner-built/zoom-plugin/skills/contact-center/android/SKILL.md`. Its subject is the Zoom Contact Center SDK for Android. The skill is meant for native Android integrations of chat, video, ZVA and scheduled callback, and it also covers campaign mode, service lifecycle and rejoin handling.